Where the guidance lands in a response depends on which model gave it. With the Claude Messages API advisor tool (beta), the executor model doing the task asks an advisor model for a plan. If that advisor is Claude Sonnet 4.6, Claude Sonnet 5, Claude Opus 4.6, Claude Opus 4.7 or Claude Opus 4.8, look in `text`, inside an `advisor_result`. For any other advisor, such as Claude Opus 5.6, the guidance is encrypted, stored in `encrypted_content`, and labeled `advisor_redacted_result`.